**Decision guide: choosing and requesting PR Review Toolkit agents**

These questions follow the recommendations in the README of the PR Review Toolkit (`pr-review-toolkit`), Anthropic's plugin of six agents for reviewing pull requests (PRs).

**Is the PR about to be created?** Run pr-test-analyzer for a test coverage check and code-reviewer as a final sweep. Two more agents depend on the change: comment-analyzer applies if comments were added or modified, and type-design-analyzer applies if types were added or modified.

**Is the PR under review, with a specific concern raised?** Any of the agents can be used for that concern. After the fix, a targeted re-review is the suggested follow-up.

**Has the code passed review?** The agent for this point is code-simplifier, used to improve clarity and maintainability.

**Are several agents needed?** The choice is between parallel and sequential requests. Parallel is faster:

```
"Run pr-test-analyzer and comment-analyzer in parallel"
```

Sequential suits the case where one review informs the other:

```
"First review test coverage, then check code quality"
```

**Did the request fail to start an agent?** The README's advice is to be more specific, to mention the agent type explicitly and to name the particular concern. A request that refers to "test coverage" is its example of naming the concern.